Page length is no sign that a Claude Enterprise custom role's permissions have run out. The Admin API drops rows for features not enabled for the organization, which can leave a page shorter than the requested `limit` while `has_more` still says `true`. To print each granted action from Python, with a key scoped to `read:members`, iterate over `client.beta.organization.rbac_roles.permissions.list`:

```python
client = anthropic.Anthropic()

permissions = client.beta.organization.rbac_roles.permissions.list(
    "rbac_role_01CdEfGhIjKlMnOpQrStUv", limit=20
)

for permission in permissions:
    print(permission.action)
```